Writing a nightly report generator, a developer wants his Python process to grab a single agent job, finish it and exit. He guesses at a method name, types `worker.run_one()`, and finds that it isn't there.

`EnvironmentWorker`, the SDK class that runs workers for self-hosted environments in Claude Managed Agents, has no `run_one()` method. Claiming a work item, which means taking it from Anthropic's work queue, is done in one of two places: `.run()`, the always-on loop that continues until cancelled, or the mid-level poller.

The single-item method that does exist is `.handle_item()`, but it neither polls nor claims. It services one item that has already been claimed. A one-job-per-process design therefore separates the two roles: something else claims, as with `ant beta:worker poll --on-work`, and `.handle_item()` does the work.